An IT coordinator at an architecture firm gets a message from a colleague: "At home I type everything into one box and Claude handles both questions and big tasks. Why doesn't my work account do that?"

The colleague is describing the new Claude experience, which merges Claude Cowork and chat so that nobody has to pick a mode. Its availability depends on the plan. On Pro, Max, and Ultra plans, it is available on web, desktop, and mobile. On Team and Enterprise plans, it is available where Chat and Cowork unified is turned on.

If the firm is on Team or Enterprise, the coordinator should find out whether Chat and Cowork unified is on there. Timing can matter too, because the rollout happens in stages and accounts on the same plan see the change at different times.